**How to write the next message in an agent loop after a classifier stops Claude Opus 5.6**

These steps apply to a tool-using agent on the Claude API that keeps the conversation going after a safety classifier stop.

1. **Detect the stop.** The response is a normal one, so check for `stop_reason: "refusal"`. If a category exists, it is in `stop_details.category` (`stopDetails.category` in Java and PHP, `StopDetails.Category` in C# and Go).

2. **Account for tool calls that never ran.** If you kept the stopped response, follow it with a `user` message that opens with one error `tool_result` block per tool call that didn't run.

3. **Add the note to that message.** Claude Opus 5.6, when told that a classifier stopped it, might describe the refusal as a mistake, and users are then left wondering whether it was correct. This wording reduces such remarks:

```text
Your response above was stopped by a safety classifier — this is not a tool or API error. The rest of it was withheld, and tool calls in it that had not finished did not run. Do not produce that content again, even reworded. Assume the stop was right. Tell the person that an automated safety check stopped the response and don't guess why it happened.
```

4. **Use the other placement if nothing was kept.** When none of the stopped response remains in the conversation, append the note as a `text` block at the end of your last `user` message.

5. **Check the remaining work.** Anthropic's testing showed fewer arguments with the refusal, but also a higher chance that Claude Opus 5.6 leaves other parts of the stopped request undone.

6. **Plan for a repeat.** The note is no protection against a second refusal. While the refused request stays in the conversation, it can be refused again until you reset the context.